**Who reviews Claude Tag results that use personal connectors?**

For Claude Tag tasks that use a member's personal connectors, owners set one review policy for the whole organization on the organization-level agent; only on the Enterprise plan does it take effect. Members may review every result ("review"), decide for themselves ("choice"), or not be offered review of every result ("direct"). A fourth value, "default", is reported when an update removed the agent's own value. The Compliance API feed (`GET /v1/compliance/activities`) shows the post-update policy in the `delegation_result_policy` field of a `ccr_agent_updated` activity, but only if that update included the policy.